Why does each final-wave question restate a whole construction at length while never repeating the problem itself? A software engineer reading through a colleague's `/math-proof:siege` run asks this after opening `DIR/r3_q1.md` in the run directory.

Both habits come from the SELECT BRIEF of that skill in the math-proof Claude Code plugin. The engine, meaning the worker that answers a query, sees nothing but the query file followed by the problem statement. A line pointing to an earlier result would therefore give it nothing to work with, so the judge writing a commit query must include the route's actual content rather than a reference to it. The problem statement already reaches the engine after the query file, and the brief's instruction is direct: "Do NOT copy the problem statement into any query."